**Status of the `anthropic.sessions.events.stream` span**

`anthropic.sessions.events.stream` is the OpenTelemetry span the Claude SDK emits when a client reads the event stream of a Claude Managed Agents session. It ends with status UNSET, not OK. An event stream has no natural end, so the SDK treats closing it as a cancel and not as a success. UNSET is therefore the normal result on every `events.stream` span, including one whose `http.response.status_code` is 200. Alerts should fire only when the status is ERROR. SDK tracing is in beta, so span names and attributes can change between versions.